**Q: The platform we use for Claude Fable 5.2 doesn't have the per-message effort beta. Are we stuck at one effort level for the whole conversation?**

No, you can still switch. Send a different top-level `effort` value on the next request, for instance moving from `medium` to `high`.

The catch is caching: changing the top-level value can invalidate the cached messages for that conversation. Per-message effort, a beta that uses the `mid-conversation-output-config-2026-07-01` header, is the method that changes levels while keeping the prompt cache. Without it, consider the possible cache loss before each switch on Claude Fable 5.2, and change levels at points where the new level is worth that cost.